**Five steps, one trigger**

Sandbox provisioning comes first, shaped by the environment configuration. Next is the agent loop, where tools are chosen from the message. Tool execution follows, real-time events flow to the application as work proceeds, and `session.status_idle` marks the point where the agent has nothing left to do. An application using Claude Managed Agents (beta) starts this whole chain with a single action: it sends the session a user event. In the Python SDK, that means calling `client.beta.sessions.events.send` with an event whose type is `user.message`.